One Go codebase that calls both recent and older Claude models needs two ways to request reasoning from the Claude API. For the recent group, which covers Opus 4.6+, Sonnet 4.6+, Fable 5/5.1/5.2 and Mythos 5/5.1/5.2, Claude chooses its own amount of thinking, selected in the Anthropic Go SDK with the `OfAdaptive` variant. For older models the developer picks a token budget, with a floor of 1024 and a value that stays under `MaxTokens`, and passes it to `anthropic.ThinkingConfigParamOfEnabled(N)`.

```go
// older models, with MaxTokens: 16000
Thinking: anthropic.ThinkingConfigParamOfEnabled(4096),
```